**Q: To compare Claude Opus 5 and Claude Opus 5.6 fairly, I send identical request bodies with no effort field. Apples to apples?**

No, the two models would run at different levels. A request that omits effort runs at `high` on Claude Opus 5 and at `medium` on Claude Opus 5.6. That one-level drop also applies when you come from Claude Opus 4.8, 4.7, 4.6, 4.5, Claude Sonnet 5.5 or Claude Sonnet 5.

To keep your current level, set `output_config.effort` explicitly:

```json
{
  "model": "claude-opus-5-6",
  "max_tokens": 4096,
  "output_config": { "effort": "high" },
  "messages": [{ "role": "user", "content": "..." }]
}
```

In Java and PHP the field is `outputConfig.effort`, and in C# and Go it is `OutputConfig.Effort`. Since you already have a benchmark, you can also test several effort levels on Claude Opus 5.6.